ADITUS Evo, an MCP connector in the Claude marketplace that links AI assistants with the ADITUS Evo event platform, lists read tools whose names begin with `get_`. Three of them concern article groups: the groups, a group by ID, and a group's article layout. Two concern access classifications, covering their article assignments and their timeslots. The listed names include:

```
get_article_groups
get_article_groups_by_id
get_article_groups_by_id_article_layout
get_access_classifications_by_id_article_assignments
get_access_classifications_by_id_timeslots
```